**Q: Which package holds the user-message classes for Claude Managed Agents in the Java SDK? I assumed it's the same one as `SessionCreateParams`.**

It is one level deeper. `SessionCreateParams` lives in `com.anthropic.models.beta.sessions`, while the two classes for sending a user message to a session come from `com.anthropic.models.beta.sessions.events`:

```java
import com.anthropic.models.beta.sessions.events.BetaManagedAgentsUserMessageEventParams;
import com.anthropic.models.beta.sessions.events.EventSendParams;
```

`BetaManagedAgentsUserMessageEventParams` builds the message itself, for example with `.addTextContent("Review the auth module")`. `EventSendParams` wraps it through `.addEvent(...)` and is the second argument to `client.beta().sessions().events().send`, after the session ID. Both belong to the beta Managed Agents API. When you make that call, have the session's event stream open already, since it delivers only events that occur after it opens.